**The model is just a request parameter, so surely I can pick a different Claude model on every turn of my agent loop with no side effects?**

There is a side effect: changing models partway through a session invalidates the prompt cache on the Claude API, so the cached prefix your loop has built up no longer applies. Choose one model for the main loop and keep it there for the whole session.

Cheaper models still have a place. When a sub-task suits one, such as sorting search results by topic, spawn a subagent that runs on the cheaper model and hand it that piece of work. The main loop never changes model, and its cache survives. Managed Agents expresses such a subagent as a `multiagent` roster entry.